**Strict tool calls that don't match (Claude API)**

Strict tool use is enabled by setting `strict: true` on a tool definition, and it makes Claude's tool inputs follow the tool's JSON Schema. A strict call might still fail to match its `input_schema`, or it might name a client tool that the request never defined. On models later than Claude 5.5, the response can then contain fewer tool calls than you expected, and the Claude API returns no error for it.